# Decision guide: can PR Steward start here, or is the work yours?

PR Steward in Claude Code doesn't start on every GitHub pull request. Some blocks clear with one action, and others mean that you handle the pull request by hand. Answer these questions to learn which case you have.

**1. Does the pull request come from a fork, or does its author lack write access to the repository?**
PR Steward skips it. Fix the failing checks and reply to review comments yourself.

**2. Did a bot open it?**
- On GitHub Enterprise Server, the failing checks are yours to fix.
- If the author is `claude[bot]`, you also fix the failing checks yourself.
- For another service's bot on github.com, PR Steward works on the pull request only when the `steward:` block in `.claude/skills/steward/SKILL.md` names that bot.

**3. Is it still a draft?**
Mark it ready for review. If you want PR Steward working while a pull request is a draft, look at the **Include your draft PRs** option.

**4. Is a different Claude session in your Claude organization already watching it?**
A cloud session with auto-fix turned on is one example. Switch auto-fix off in that session, then post `@claude steward` again.

**5. Is PR Steward waiting to be asked?**
It won't start by itself when the repository is set to **Manual**, or when your own option is **Off** or **Only when tagged**. On a pull request that a person opened, the comment `@claude steward` starts it.